A consulting manager at a firm that advises hospitals wants to know whether an AI model can keep up when a company works with thousands of clients at once. Speed alone is not enough for her, because the work has to be right. On Anthropic's Claude healthcare solutions page, David Zito, President Performance Services at Premier, addresses both points. He says Claude handles the complex healthcare workflows that Premier's teams deal with daily "accurately and securely." According to Zito, Premier's engineers are shipping faster, and its consultants are delivering insights "with unprecedented speed." He ties this to scale: "When you're serving 4,400+ healthcare organizations, that combination of capability and velocity is critical." The account is Zito's own, given as a Claude customer.